# Key terms: where a self-hosted Claude Managed Agents server sends model calls

**Self-hosted Claude Managed Agents.** The form of Claude Managed Agents in which you run the server. Your Anthropic account team handles requests for access.

**Inference provider.** The service that receives the server's model calls. With no change to the settings it is the Claude API. Three clouds and a gateway of your own are the alternatives.

**`inference.provider`.** The setting that picks the provider. Each of its five values pairs a destination with a way to authenticate:

- `anthropic`, the default, calls the Claude API with `ANTHROPIC_API_KEY`.
- `bedrock` calls Amazon Bedrock with your AWS credential.
- `vertex` calls Claude Models on Google Cloud (Google managed) with Google Application Default Credentials.
- `foundry` calls Microsoft Foundry with a Foundry API key or Microsoft Entra ID.
- `gateway` calls a model gateway that you run, with a key or token that the gateway accepts.

**Ignored variables.** Once the value is anything other than `anthropic`, a Claude API key is unnecessary, and `ANTHROPIC_API_KEY`, `ANTHROPIC_AUTH_TOKEN`, and `ANTHROPIC_BASE_URL` have no effect. A single case breaks the rule: a model gateway whose key you tell the server to read from one of those variables.

**Claude API ID.** The name an agent uses for its model, for example `claude-opus-5-6`. Translation to the provider's naming happens in the server, so the same agent definition runs on any provider that serves the model. You might have to add a model to the server's settings if it is newer than the server's release.

**Feature support.** Certain tools and agent settings vary by provider. Review what each provider supports before committing to one.